**Recognizing GitHub MCP tools in agent activity**

When the Claude Cookbook's observability agent (notebook of September 12, 2025, Python Claude Agent SDK, model `claude-opus-5-5`) searches repositories or issues, reads commits, files or pull requests, the printed tool names reveal which Model Context Protocol (MCP) server handled the call. The server was registered in `mcp_servers` under the key `github`, and `allowed_tools` names it as `mcp__github`. Its individual tools share the prefix `mcp__github__`:

```
mcp__github__search_repositories
mcp__github__search_issues
mcp__github__list_commits
mcp__github__get_commit
mcp__github__get_file_contents
mcp__github__list_pull_requests
mcp__github__pull_request_read
```